**Q: My homework-checking tool sends student programs to Claude Fable 5.1 and asks whether they compile. Some come back refused. How should I phrase the question?**

Ask about bugs rather than compilation. Compile-check phrasing is one of the situations that make false positives from Claude Fable 5.1's safety classifiers more likely, and a blocked request returns `stop_reason: "refusal"`.

Replace this wording:

```text
Does this program compile without errors?
```

with this wording:

```text
Are there any bugs in this program?
```

The change lowers the chance of a false refusal but does not guarantee there will be none, since false positives still occur on Claude Fable 5.1.